# Code review: a `managed-settings.json` for Claude Code v2.1.282 or later

This file is the policy an administrator plans to deploy to every developer's machine:

```json
{
  "allowManagedPermissionRulesOnly": "true",
  "disableAllHooks": "true",
  "permissions": {
    "deny": "Read(./.env)",
    "allow": ["Edit(~/CoworkProjects/**)"]
  }
}
```

**`allowManagedPermissionRulesOnly`: drop the quotes.** Claude Code reads the string `"true"` as the Boolean here and puts a notice in `/status`. A value it couldn't read at all would fail closed: this key, like `disableAutoMode` and `skipDangerousModePermissionPrompt`, has a single restrictive value and reads as that value until fixed. The report would say the key `was present but invalid` and name the value applied. A `null` would remove the key.

**`disableAllHooks`: the same typo has a different result.** In settings you deploy, an invalid value for this key, even a quoted Boolean, is dropped with a warning, because enforcing `true` would also unload your managed hooks. An invalid value from an embedding host, the application that launched Claude Code, can still switch off user, project and local hooks.

**`permissions.deny`: make it a list.** Write `["Read(./.env)"]`. While a `deny` or `ask` list can't be read at all, Claude Code withholds `allow` and `additionalDirectories`, so the `Edit` grant would not apply without the restriction beside it. The report names each withheld grant and the unreadable list. The `autoMode` block works similarly: a `soft_deny` or `hard_deny` list that is unreadable, or that lost an invalid entry, withholds `allow` and `environment`.

**Test before merging.** Dropped entries show up in a startup dialog in interactive sessions, in a stderr summary for `-p` runs, and in `claude doctor`, which gives the source and field for each.